# Architecture decision record: which Claude Opus version for a fast mode endpoint

**Context.** An autocomplete service calls Claude Opus 5 in fast mode on the first-party Claude API. The team is weighing a model upgrade and may later deploy on Microsoft Foundry or Google Cloud Vertex AI.

**Option A: stay on Claude Opus 5.** Fast mode for this model is a research preview on the first-party API. Each Messages API request carries beta `fast-mode-2026-02-01`, and pricing is $10 / $50.

**Option B: Claude Opus 5.5.** Fast mode is priced at $8 / $40, and the beta flag is no longer needed. Foundry offers it only when hosted on Azure, through its own deployment named `claude-opus-5-5-fast`. Vertex AI does not offer it for this model.

**Option C: Claude Opus 5.6.** This model has no fast mode on any platform unless the Fast Mode docs page lists it. It also comes with the history-editing enforcement associated with thinking block binding, which applies to every account on Claude Opus 5.6, Sonnet 5.6, Fable 5.2 and Mythos 5.2. Code that rewrites earlier turns would need review first.

**Decision.** Option B.

**Consequences.**

- The fast mode beta value is removed from requests.
- A Foundry rollout needs the Azure-hosted fast deployment. The hosting option matters for other features too: per-message `effort` (beta) on Claude Opus 5.6 and on the Fable and Mythos models requires a Hosted on Anthropic deployment. Foundry's other supported models, Opus 5.5 included, have no such hosting limit for that feature.
- A Vertex AI rollout would force another model choice. Fast mode there covers Claude Fable 5.2 and Claude Mythos 5.2, with Opus 5.6 added only if the Fast Mode page lists it for that platform.